A validation error results when a screenshot or zoom image that exceeds the model's limits is returned as `tool_result` content to Claude's computer use or browser use toolsets. These images are exempt from automatic downscaling and must be resized in the application beforehand. Other oversized images are shrunk by default. Developers who prefer an error for those too can request it by setting the image block's `transformations` field.